**Questions a security lead asks about MCP tunnel compromises in Claude Enterprise**

*What could an intruder do with stolen tunnel material?*
Someone who holds the connect token plus a certificate's private key from the tunnel stack (the software that your engineer runs in a cluster or on a host) can operate a proxy that Anthropic trusts. Your requests become readable to that person. The compromise response therefore shuts the tunnel down and replaces it.

*Which exposed secrets call for the compromise response?*
Two kinds do. The first is a possible exposure of both a connect token and a setup token. The second is a possible exposure of the private key of your certificate authority (CA) or server certificate. The `mcp-tunnel` Secret and the `data/` directory count as well, because either can hold that key.

*Does suspicion count, with no known leak?*
Yes. A suspected intruder in a cluster or host that runs the stack, or in an Owner's account or session, is enough. For a cluster or host, respond for every tunnel that has an install there.

*Are there other triggers?*
Respond when you have checked each install's CA fingerprint and nobody can account for a CA or token on the tunnel. Respond also after two failed attempts to revoke a leaked token.

*What if nothing above fits?*
Use the procedure for responding to a leaked token instead.

*Must every tunnel be archived when only an Owner's account is in doubt?*
No. Check each tunnel first, and archive only one that has an unknown certificate or token. When every tunnel comes back clean, stop and tell the engineer who runs the stack. The later steps apply only to an archived tunnel.